**Message Batches API**

The Message Batches API is the part of Anthropic's Claude API that processes large volumes of Messages requests asynchronously. A developer groups many requests to Claude into one batch, submits it, checks its status while it is processed, and retrieves the results after it ends. Handling requests this way reduces costs by 50%. The combination of asynchronous processing and lower cost suits bulk operations, such as sending Claude a long list of separate questions.